The EDEN by Basecamp Research connector gives Claude access to two capabilities of EDEN, Basecamp Research's biological foundation model. The first is antibiotic design, named EDEN-AMP, where AMP stands for antimicrobial peptide. The second is vaccine target prioritisation, named EDEN-Immunogenicity, which predicts the probability that a protein-coding antigen will trigger an immune response. Both capabilities are offered for research use only.